**How do I take an install policy off one of our company plugins through the API?**

With the Claude Enterprise Plugins API, send `DELETE /v1/organizations/plugins/{plugin_id}/installation_settings/{target}`. An installation setting controls who can use an organization-owned plugin, and each call removes the setting for one target: the literal `organization`, or a group's `rbac_group_` ID. Your Enterprise Admin API key needs the `write:plugins` scope.

Looking for the change on the plugin record won't work, because removing a setting leaves the plugin's `updated_at` as it was. The removal is recorded on the Activity Feed instead. This API is available only to Claude Enterprise organizations, and not to those with HIPAA readiness enabled.